A worker in a self-hosted Claude Managed Agents sandbox can claim a work item and then fail it, most often because mounting a memory store went wrong. The log entry for that error exists only on the worker host, so the client has to recognize the failure by its symptom. The session goes idle with nothing to respond to: no `agent.custom_tool_use` is outstanding, and no `agent.tool_use` or `agent.mcp_tool_use` is waiting in the `ask` state. Yet the `stop_reason.type` on the `session.status_idle` event reads `requires_action`.